`MemoryToolHandler` is the Python notebook class that backs the memory tool's `/memories` directory in the Claude Cookbook context engineering tutorial (March 20, 2026). Passing the same instance to two calls of the notebook's `run_research_session` helper gives the second session the first session's notes:

```python
memory = MemoryToolHandler()
memory_s1 = run_research_session(
    S1_TASK, memory_handler=memory, max_turns=15, label="memory/s1",
)
memory_s2 = run_research_session(
    S2_TASK, memory_handler=memory, max_turns=12, label="memory/s2-with",
)
```

Here `S1_TASK` and `S2_TASK` are the task prompts. A newly created `MemoryToolHandler()` begins with an empty `/memories`, so an agent given one must return to the original documents.